After you set a new password on a website, Claude's stored copy of that login still contains the old one. Replacing the copy has no effect on the website's own password, and it gives the stored password a fresh 90-day period before expiry. To do it, open the login in your saved logins and select "Update password." Saved logins, the beta feature that lets Claude sign in for you in its browser, is reaching Pro, Max, and Ultra plans in the US gradually.